Admin and Billing are the two roles that let a test user link an organization to a Linked billing app in the Claude Platform OAuth beta. A test user is a person whom you name so that they can link before the app is live, and they need one of these roles in the organization that they link. Until the app is live, that organization can be the same one that owns the app.